Bridging machine and human translation without giving up efficiency was the aim of an AI-driven localization process built after a company realized that quality matters as much as speed and cost. Its AI work had started with getting customers translations faster and more cost-effectively. The company is Lokalise, and the account of that realization comes from its CMO, Etgar Bonar, in a case study on claude.com.